The Office Telemetry Log remains available on client devices running Windows, so it can still be used to troubleshoot Claude for M365. It is separate from Office Telemetry Dashboard, which Microsoft no longer supports and whose removal from Microsoft 365 Apps for enterprise Microsoft has documented. The log is not part of that removal. It can list add-in CPU and runtime error events, provided that the `EnableLogging` policy has been turned on.